**Subject check and connection check**

The subject check and the connection check are two different things in Claude Tag's federated agent access. The subject check is performed by your authorization server on every identity token Claude presents, and it confirms that the token belongs to your organization. The connection check is a probe that the console runs when a gateway is connected. It does not run for token endpoints, so an authorization server connection never receives it.